**`Algorithm Ed25519 not found` when preparing an MCP Registry TXT record**

On macOS, the error `Algorithm Ed25519 not found` appears because the system `openssl` binary is LibreSSL, which does not implement Ed25519 in `genpkey`. Someone setting up DNS authentication for the official MCP (Model Context Protocol) Registry, in preview, needs OpenSSL at version 3.0 or newer for these steps:

```bash
openssl genpkey -algorithm Ed25519 -out key.pem
openssl pkey -in key.pem -pubout -outform DER | tail -c 32 | base64
```

Together they generate the key pair and print the public key for the `k=ed25519` TXT record, which is the registry's Ed25519 codepath.